**Q: I'm new to this. If Claude Code is helping explore trading signals, how does it know where our data lives or how we like our code written?**

In the signal-exploration workflow that Anthropic describes in its guide "The AI Investment Firm", that context comes from a standing brief. Claude Code runs inside the quant research codebase, and the brief describes three things: the data catalog, the backtester, and the coding conventions. The catalog covers the firm's data, the backtester is the tool that tests signals on historical data, and the conventions cover how code is written. The guide lists this setup under the use case of exploring and backtesting signals in the firm's data and tools.